The default file listing shows nothing left, so a developer at a window-cleaning franchise considers the old Amazon S3 bucket behind its internal scheduling helper ready to disconnect from Claude. An empty listing isn't enough evidence.

Before deleting an Enterprise Frontier Safeguards (EFS, beta) storage destination on Claude Platform, which ends Anthropic's use of the bucket, `slab/` and `media/` should be empty in two places: at the top of the bucket and under `safeguards-data/`. Empty also means free of old object versions and delete markers, since both count.

The bucket keeps versions, and its lifecycle rules clear old versions and markers at least 3 days after each delete. The developer should check versions in all of those prefixes, wait out that period after the latest delete, and keep Anthropic's access until the storage destination's delete finishes.